**Q: We run LiteLLM, and it forwards everything to Bedrock. So for the Claude Office add-in I should pick the Bedrock option, right?**

No, pick `gateway`. The `/claude-for-msft-365-install:setup` wizard asks first whether you already run an LLM gateway (LiteLLM, Portkey, Kong, etc.), and it calls this the thing admins get wrong. If you have one, `gateway` is the correct path even when the gateway routes to Vertex or Bedrock underneath, because the add-in talks to your gateway, not to Google or AWS. You just need the gateway URL. Admins without a gateway choose `vertex` or `bedrock` according to where their infrastructure lives, and in that case the add-in authenticates directly to the cloud provider.